Anything a slide deck, a video file or a PDF can hold can be made as a web page, in the view of Anthropic product designer Nate Parrott. Pairing that idea with his finding that Claude handles HTML very well, he had Claude generate HTML and set up a two-pane layout: the user chatted on the left side and watched the result appear on the right. This split-view HTML playground was the starting point of Claude Design.